**Q: I know how many people use each skill. How do I find out how many times it actually ran?**

Read `invocation_count` from the Claude API's Get Skill Usage endpoint, `GET /v1/organizations/analytics/skills`, which serves Claude Enterprise organizations using a key with the `read:analytics` scope. That field is the total number of times the skill was invoked, so it gives the number of uses, while `distinct_user_count` gives the number of users. Only explicit activations by the model or by a user's slash command are counted. You can add daily values together for total uses over a period, or let date-range rollup mode (`starting_date`/`ending_date`) return that sum directly. Expect null when invocation reporting is not enabled for your organization.